Hundreds of customer comments have piled up for a boutique hotel, and its owner, Tomasz, cannot read them all. He wants to know how guests feel overall and which subjects they keep raising.

The Local Falcon MCP server addresses this by analyzing reviews with sentiment and topic breakdowns. Sentiment answers his first question, about how guests feel, and topics answer his second, about what they discuss. Local Falcon is a plugin in the Claude marketplace that connects Claude to a Local Falcon account, and two of its tools concern review analysis:

```
listLocalFalconReviewsAnalysisReports
getLocalFalconReviewsAnalysisReport
```

The first, `listLocalFalconReviewsAnalysisReports`, lists the reviews analysis reports. The second, `getLocalFalconReviewsAnalysisReport`, retrieves one of them. With his Local Falcon account connected to Claude, Tomasz has these two tools for reaching the sentiment and topic breakdowns of his hotel's reviews.